**`anthropic_beta` on Amazon Bedrock's bedrock-runtime**

`anthropic_beta` is the request-body array in which bedrock-runtime callers on Amazon Bedrock send the beta for Claude's thinking progress updates:

```json
"anthropic_beta": ["thinking-display-updates-2026-08-18"]
```

Progress updates are `thinking` blocks with text, returned under `display: "updates"`. They have beta status on all of their listed platforms: the Claude API, Amazon Bedrock (bedrock-runtime included), Claude Platform on AWS, Microsoft Foundry, and Claude Models on Google Cloud, both Anthropic managed and Google managed.